An entry on a material contracts schedule typically draws on several places. The diligence inventory provides the VDR (virtual data room) reference, and diligence findings show whether the deal requires consent. Annual or total value is taken from the contract or from management data. The contract itself gives the counterparty name, title or type, date, and term or expiration. The entry also needs the prong, or condition, of the Material Contract definition that the contract meets. This field list is Step 3 of material-contract-schedule, a skill in the corporate-legal plugin of Anthropic's claude-for-legal repository.